After copying the client ID and secret for her school's Zoom App, an IT coordinator named Hana still has one mandatory line empty: the address that the authorization flow calls back to. She can't find it on the credentials screen. According to the Zoom Apps SDK environment variables reference in the partner-built Zoom plugin, kept in Anthropic's knowledge-work-plugins repository, this setting is `ZOOM_APP_REDIRECT_URI`, the OAuth callback URL, and it is required. It sits in a different place from the client ID and client secret, which come from App Credentials. The path for the callback URL is Zoom Marketplace -> your Zoom App -> OAuth allow list / redirect settings. Hana opens her app in Zoom Marketplace, goes to those redirect settings, and copies the URL into her `.env` file after the key name:

```
ZOOM_APP_REDIRECT_URI=
```